`runtimeClass.name` in the `cma-sandboxes` Helm chart names the Kubernetes RuntimeClass under which Claude Managed Agents sandbox pods run. Its default is `gvisor`, and this command shows what the cluster offers:

```sh
kubectl get runtimeclass
```

With `platform: eks`, the chart itself creates the RuntimeClass for the node group that has gVisor's `runsc` installed. Setting `runtimeClass.create` to `false` stops it from doing so.